A poem, a sentence translated into Spanish, the sum of 12 and 30, a casual chat: `claude-opus-5-6` answers requests like these straight away, even when a sandbox is on offer in the Claude API call. Factual questions, well-known math facts and simple unit conversions get the same direct treatment. The reason is that listing the code execution tool in `tools` leaves the decision to Claude, which weighs whether execution would help before it runs anything.